To receive a business summary at a fixed time each Monday, an owner selects "weekly" while setting up the workflow. The result can optionally go to a standing dashboard through an artifact or a website. Uploading a spreadsheet is another route, in which case Claude uses whatever the owner shares to build the brief and reports. These options belong to `/monday-brief`, the weekly brief in Anthropic's Claude for Small Business.